A Go service that uses Claude Platform on AWS supplies its workspace ID in one of two ways: through the `ANTHROPIC_AWS_WORKSPACE_ID` environment variable, or through the `WorkspaceID` field of an `anthropicaws.ClientConfig`. That config value is then passed, along with a context, to `anthropicaws.NewClient(ctx, cfg)`. The constructor comes from the Anthropic Go SDK package `github.com/anthropics/anthropic-sdk-go/v2/aws`, imported as `anthropicaws`, and this integration is available in beta.